**The Test setup button in the Claude Console**

**Test setup** is the Claude Console control that asks Anthropic to check a bucket connected for customer-owned storage, a feature of Enterprise Frontier Safeguards (beta). Clicking it sends the very request that the Admin API sends when you activate an External Storage, Anthropic's record of your bucket. In the Python SDK, that equivalent call looks like this:

```python
client = anthropic.Anthropic()

storage = client.beta.organization.external_storage.activate(
    "estrg_01SDCCSbTxrXDpWc1phhtcfK"
)
```